# Worked Example: Tabulating a Skill's Versions on Google Cloud

A developer who reaches the Claude API through Google Cloud (Anthropic managed) wants a table showing each version of one skill and when it was created. The beta List Skill Versions endpoint supplies the rows.

On this platform the host is `claude.googleapis.com`. The URL names the Google Cloud project, the location `global` and the workspace, followed by `/invoke` and the endpoint path. Authentication is a bearer token that gcloud prints from the application-default credentials:

```bash
curl https://claude.googleapis.com/v1/projects/$ANTHROPIC_GOOGLE_CLOUD_PROJECT/locations/global/workspaces/$ANTHROPIC_GOOGLE_CLOUD_WORKSPACE_ID/invoke/v1/skills/$SKILL_ID/versions \
    -H 'anthropic-version: 2026-10-21' \
    -H "Authorization: Bearer $(gcloud auth application-default print-access-token)"
```

The developer turns each entry of the response's `data` array into one row. An example entry, with placeholder text for `id`, `name` and `description`, shows which fields can become columns:

| Field | Example value |
|---|---|
| `id` | `"id"` |
| `created_at` | `"2024-10-30T23:58:27.427722Z"` |
| `name` | `"name"` |
| `description` | `"description"` |
| `skill_id` | `"skill_01JAbcdefghijklmnopqrstuvw"` |
| `type` | `"skill_version"` |

For this table the developer keeps `id`, `name` and the `created_at` timestamp.

The last step is to confirm that the table is complete. If the response's `next_page` field contains a token, the developer repeats the call with that token in the `page` query parameter and appends the new rows. Once `next_page` comes back as `null`, no more versions remain to fetch.